Roster membership in Claude Managed Agents (beta) passes none of the coordinator's configuration to a separately created worker. The roster is the list of agents a coordinator can delegate to, and a worker's entry in it only points at that agent. When called, the worker runs with the `model`, `system` and `tools` from its own definition. Billing follows the same rule: the worker's tokens are charged at the rates of the worker's model, so choosing a smaller model for it reduces cost.